To see at a glance how full the context window is while working in Claude Code, a user can add a live forecast to the band above the prompt. The plugin that does this needs only a single hooks module, which reads real usage figures and renders one line of interface. Among the three mods in the `claude-code/mods` folder of anthropics/claude-code-playground on GitHub, it is the smallest; the other two are `blast-radius` and `replay-theater`. Its name is Token Weather, and its files are in `claude-code/mods/token-weather`.